**Does the `display` setting affect whether I get `estimated_tokens`?**

*My service routes requests to several Claude models with one shared config: summarized thinking plus the token count beta.*

It does on most models. With the `thinking-token-count-2026-05-13` beta header on a streaming Claude API request, the rule for `estimated_tokens`, the approximate reasoning token count on `thinking_delta` events, splits two ways:

| Model | When estimates arrive |
| --- | --- |
| Claude Opus 5.6, Claude Sonnet 5.6 | With any `display` value |
| Other models | With any `display` value except `"summarized"` |

Your shared config therefore yields estimates only on Claude Opus 5.6 and Claude Sonnet 5.6. For the other routes, either pick a `display` value other than `"summarized"` or hide the counter when summaries are on.